**Troubleshooting token counting in the Claude API**

These entries cover `client.messages.count_tokens()`, the call that returns the number of input tokens in a request before you send it.

**Problem: the request refers to a file, and token counting can't count it.**
Check how the file is supplied. Token counting can't count a file sent by URL or by file ID. Give `count_tokens()` the file as base64 instead. Nothing has to change in the real request: an app that answers questions about contracts and sends each one by file ID can keep doing so, and use base64 only for the count.

**Problem: the count is higher than expected for the user's message.**
The number isn't limited to one message. It covers everything in the request: the system prompt, the messages with their files, and any tools. Compare it with the full request and not with the text that the user typed.

**Problem: a file that used to pass the app's token limit is now rejected.**
Look for a recent change of model. Claude models differ in how they split text into tokens, and Claude Opus 4.7 and later models can turn the same text into up to about 35 percent more tokens than earlier models. A file that was under the limit on the old model can be over it on the new one.

**Problem: requests moved to a new model, but the counts didn't change.**
The `count_tokens()` call may still name the old model. Whenever an app switches its requests to another model, it must update the `model` in its counting calls too, and count each request with the new model.